To eliminate audio popping entirely from the ElevenLabs and Claude voice assistant, first upgrade to a paid ElevenLabs tier, since the free tier requires MP3 and popping is expected behavior there. Then modify the script to use a PCM format in place of MP3. The ElevenLabs <> Claude cookbook in Anthropic's claude-cookbooks repository explains that PCM streams more cleanly, without decoding issues, and names the format to use as `pcm_44100`.